**Update instructions for package-manager installs on Windows**

Windows users who install Claude Code through a package manager need update instructions that fit how it was installed. On January 9, 2026, version 2.1.2 added automatic detection of one such installation method, along with update instructions for it. The method that gained this support was winget, the Windows Package Manager.